**Did a two-year-old key time out?**

After pointing a staffing script at one more Admin API endpoint, a developer at a furniture retailer gets `403 Forbidden`. The script manages the retailer's Claude Enterprise organization with a secret created long ago in claude.ai, and she suspects it has aged out.

Age isn't the cause. Her secret is an Enterprise Admin API key, the credential a program uses to manage a Claude Enterprise organization, and that kind of key doesn't expire. A key that lacks a scope an endpoint needs fails with `403 Forbidden`, and the error message names the scopes the endpoint accepts.

A scope can't be added to an existing Enterprise Admin API key, so she replaces the key. She creates one in claude.ai with every scope the script needs, switches the script to it, checks that its calls succeed, and deletes the old key.